One credential for everything was the plan at a sports league whose clubs are child organizations under a parent. Totals arrive fine, but a split by the `team` label fails with a `400` error, and project names can't be looked up. In Claude Platform's usage and cost reports (beta, header `analytics-usage-cost-2026-08-24`), a parent organization's key reports across its child organizations, yet two jobs need each child organization's Analytics API key.

The first job is grouping or filtering by tag, whether a project tag (`claude_project`) or a chat and session tag (`claude_apps`). Each organization has its own tags, so the parent key gets the `400`. The second job is getting project names, since the parent key can't call Get Chat Project Usage or Get Project Usage. The league's script should loop over the clubs with each club's key for both.